A platform engineer wants to halt Claude whenever a reply mentions a deprecated internal library. He extends the script that already reformats replies on screen in Claude Code so that it returns `continue: false` and a `systemMessage`. Nothing stops, and his warning never shows.

His script is a MessageDisplay hook, and that event has no decision control. It cannot block the message, and it cannot alter what the transcript stores or what is sent to Claude. From the hook's JSON output, Claude Code acts on `displayContent`, the text shown in place of the current batch, and discards both `systemMessage` and `continue`.

He can still make the warning visible by adding it to the text he returns in `displayContent`. That changes the screen only, so Claude never reads the warning and the turn carries on.